**Before I bug the network team: do we need an inbound firewall hole so Anthropic can call `kubernetes.default.svc.cluster.local` when our pods federate with the Claude API?**

You don't. Workload Identity Federation supports private issuers through `inline` mode, where you register the cluster's signing keys directly:

```json
{
  "name": "onprem-k8s",
  "issuer_url": "https://kubernetes.default.svc.cluster.local",
  "jwks": {
    "type": "inline",
    "keys": [{ "kty": "RSA", "kid": "...", "n": "...", "e": "AQAB" }]
  }
}
```

In this mode Anthropic never attempts to reach `issuer_url`. It only compares that value with the `iss` claim in the pod's JWT. Get the keys with `kubectl get --raw /openid/v1/jwks` from inside the cluster. The cost is upkeep: after a signing key rotation, exchanges fail with a signature error until you push the new keys.